A plumbing estimate tool keeps a page of credits for every Claude Sonnet version it has shipped with. The developer typed the entry for Claude Sonnet 3.7 from memory, putting "sonnet" before the number as in the other Sonnet links, and now wants to verify it.

The order is reversed for this model. The Claude Sonnet 3.7 System Card, which gives performance and safety details for Claude Sonnet 3.7, is at:

https://www.anthropic.com/claude-3-7-sonnet-system-card

Here the version `3-7` comes before `sonnet`. The system card URLs for Claude Sonnet 4.5, 4.6, 5 and 5.5 put `sonnet` first and the version second, as in https://www.anthropic.com/claude-sonnet-4-5-system-card. The document's title still reads "Claude Sonnet 3.7 System Card", so the title is no guide to the address. The Claude Platform "Model cards" page carries the exact link.